Starting a task in a browser tab and finishing it in the Claude desktop, web, or mobile app became possible with a change that Anthropic announced on August 12, 2026. The same change saves side panel conversations to the user's history and lets the user's skills and connectors work in the browser. All of this follows from the side panel of the Claude in Chrome extension now running as a Claude Cowork session.